A woman who sells handmade candles online has a photo of a presenter and wants the same presenter holding one of her jars, as the opening frame of a short selfie-style ad. She wonders which image model her Claude Code setup will reach for.

The QuickDesign skill, in the `quickdesign` plugin of the GitHub repository anthropics/claude-plugins-community, answers this on its model page `nano-banana-2.md`. It makes Nano Banana 2 the default for image edits, multi-reference product composition, angle changes and state changes. The page gives the slug `nano-banana-2`, identifies the model as Gemini 2.5 Flash Image, and lists category `image_edit`, provider fal or kie, and status primary. The skill calls it cheap, at about 12 credits per 2K edit, and fast. It also names it the canonical pre-stage for any UGC (user-generated-content style) video that needs a custom first-frame composition, which is exactly her case.